**`terraform destroy` on Bedrock Managed Agents: what actually happens to my stuff?**

It depends on the resource. On Claude Managed Agents on Amazon Bedrock, the Anthropic Terraform provider archives an agent (`anthropic_beta_bedrock_agent`), and that archiving is permanent. A memory store (`anthropic_beta_bedrock_memory_store`) or a memory (`anthropic_beta_bedrock_memory`) is deleted. All three types call beta APIs.

Agents and memory stores on Bedrock also have deletion protection. While a resource's `deletion_protection` argument is on, the provider stops with an error instead of destroying or replacing it. So if your destroy would remove a protected agent or memory store, the plan fails and nothing is destroyed.